The tool runner (beta) in Anthropic's Claude API SDKs marks the end of an agent run through iteration itself. It keeps yielding assistant messages while Claude calls tools and stops once Claude no longer does, so the last message yielded is the final response. Finding the final turn is easier this way than in a manual loop, and is no reason to write one. Most SDKs add a one-shot variant as well, under names that differ by language:

```
runner.until_done()
runner.runUntilDone()
RunToCompletion()
```